# Decision guide: which workspaces should a federation rule cover?

A Claude API federation rule binds an external OIDC identity to Anthropic. It tests a verified JWT against its match conditions and mints an OAuth access token for its target. However many workspaces the rule is enabled for, each minted token is scoped to just one of them, and the caller chooses which at exchange time when there is more than one. The beta endpoint `POST /v1/organizations/federation_rules` lets you set coverage in three ways.

| Need | What to do |
|---|---|
| One workspace | Send its tagged ID in `workspace_id` |
| A chosen set of workspaces | Create the rule with one `workspace_id`, then add others through the `/federation_rules/{federation_rule_id}/workspaces` sub-resource |
| Every workspace in the organization | Set `applies_to_all_workspaces` to true |

Choose the last option only if you also want future workspaces covered, since it includes those created after the rule. With the flag on, token exchange ignores `workspace_ids`, even when that list still contains entries.

Enabling a workspace is separate from membership in it. For rules enabled through `workspace_ids` or `applies_to_all_workspaces`, an exchange is rejected unless the target service account belongs to the resolved workspace. Membership of the default workspace is implicit. Creating the rule does not test membership, so the gap first shows at exchange.

Older rules can look different. On a returned rule, `workspace_id` is the legacy single-workspace binding, and `workspace_ids` is the preferred field. A rule that has only the legacy binding may show an empty `workspace_ids` and does not enforce the membership requirement.